**`-workspace-claim-size` and `-workspace-storage-class`**

These two `cma-dispatcher` flags shape the `workspace` claim that the dispatcher writes onto each Sandbox on the direct path, where it creates a CMA session's Sandbox without a SandboxClaim. `-workspace-claim-size` sets the size, 10 GiB by default. `-workspace-storage-class` names the storage class, and the cluster default applies without it. The dispatcher writes this claim because it copies no `volumeClaimTemplates` from the SandboxTemplate at either API version: the GKE add-on's `v1alpha1` template schema stores none. A template that defines its own `workspace` volume keeps it.